**Q: A colleague told me that when Anthropic announced the Claude for Word beta in April 2026, it went out to every paid plan. Is that accurate?**

Your colleague has the scope wrong. The update, dated April 10, 2026, named two plans: it said the Claude for Word beta was available on Team and Enterprise plans. Anthropic added that note to its article "Advancing Claude for Excel and PowerPoint." The mix-up may come from the same article, which describes skills in Excel and PowerPoint as available on all paid plans. That broader wording applied to the Excel and PowerPoint add-ins, while the Word update listed only Team and Enterprise.